**If one of my browser driver's methods throws, does the whole agent run die?**

Usually it survives. In the beta browser toolset of Anthropic's Python and TypeScript SDKs, the outcome depends on which exception a member (a driver action) or the SDK raised.

With `ToolError`, Claude reads the exception's message as an error result, and the run continues.

Other exceptions also become error results and let the run continue, but the text has a prefix. Python produces `ClassName: message`, and TypeScript produces `Error: message`.

The exception to this pattern is `ToolsetUsageError`, which stops the run and gives Claude nothing to read.